A bond's coupon details and its maturity date are examples of reference data, meaning facts that describe the bond itself. Claude users who need to look up such information have a plugin for it in the Claude marketplace. That plugin is ICE Data Services, which pairs the reference lookups with queries on U.S. bond trades reported to FINRA TRACE and MSRB RTRS.